The Azure Identity client library offers an alternative to calling Azure's token endpoints directly when a workload that already uses it federates with the Claude API. Request the Microsoft Entra token from `DefaultAzureCredential` with the scope `api://<APP_ID>/.default`, where `<APP_ID>` is the audience app registration's client ID. Then supply it to the Anthropic SDK's identity token provider option, called `identity_token_provider` in Python. The library picks the right endpoint on every Azure platform, AKS with Entra Workload Identity included.